**`THEME` in the pptx skill**

`THEME` is the object defined first when Anthropic's pptx skill builds a structured deck (theme, layouts, placeholders, sections) with `pptxgenjs`. In outline:

```js
const THEME = { name, headFontFace, bodyFontFace, colors: { dk1, lt1, dk2, lt2, accent1 … accent6, hlink, folHlink } }
```

The colors are given in hex. `pres.theme` accepts the two fonts and nothing else. After that the script names no font: titles take the heading font and other text takes the body font. Chart text is the exception, because it is hard-coded Arial. Its `*FontFace` options should be `"+mn-lt"`, the theme body font; `"+mj-lt"` is the heading font.